**Q: I keep seeing "Interceptors WG" mentioned in MCP discussions. What does that group actually do?**

The MCP Interceptors Working Group is a working group of the Model Context Protocol (MCP) community. Its mission is to standardize how context operations are intercepted, validated, and transformed at key points in the agentic lifecycle. A context operation is anything that shapes what an agent sees. That includes operations MCP itself defines, such as tool invocations, resource access, prompt handling, sampling, and elicitation, and also operations outside MCP, such as LLM completions and custom application-specific workflows. The group's charter, first issued on 2026-04-21, commits it to producing specification extensions and reference implementations for this purpose.